**Getting a brand skill to enforce, not just suggest**

If a brand skill made in Claude Cowork is meant to hold the line on brand rules instead of offering advice, it needs to turn down off-brand patterns. A refusal that comes with an explanation also shows the colleague what went wrong. Both effects come from defining the failure case when you ask Claude for the skill, with a clause like "refuse off-brand patterns with a short reason."